**If we export the Claude Enterprise security center for our auditors, does that count as proof that we're compliant?**

No. You can download the security center page as a report and share it with auditors and relevant stakeholders, but Anthropic describes the security center as guidance based on its own recommendations. In Anthropic's words, it is "not a certification or a guarantee of compliance with any law or standard." What the report does show is how each control was verified: it marks the controls that the page checked automatically and the ones that an Owner confirmed. The security center, which compares Claude settings with Anthropic's recommended configuration, was announced in beta on November 5, 2026.